Relative paths such as `data/tunnel-token`, `data/tls.crt` and `data/ca.key` appear throughout the token rotation and certificate renewal commands for MCP tunnels on Claude Platform (research preview). On a Docker Compose host, those commands are meant to be run from one particular place: the directory that holds `docker-compose.yaml` along with the `data` and `config` folders. That deployment directory is `mcp-tunnel/`, so enter it first.